# Comparison: What Four Claude Code Mods Refuse

Several of the mods that ship inside Claude Code, plugins built on a hooks module, exist partly or wholly to say no. They differ in what they block and whom they block.

| Mod | What it stops |
| --- | --- |
| `privacy` | A shell, file, web fetch or MCP call carrying the signed-in account's or git's email address beside a word that declares who is calling; also a `user`-tier plugin's own `$.session.identity()` |
| `hipaa-default` | A plugin's or settings hook's own call to an administrator-blocked MCP or connector tool, or to any tool, file or process where a managed deny rule covers the call |
| `telemetry` | Rows and marks from installed plugins that are neither built-in nor official |
| `sec-default` | Plugins a person installs reaching organization configuration, or running the model's call before it is allowed |

The built-in `privacy` mod refuses the email-bearing call with no prompt, so that the address does not go out as a client's identity. `hipaa-default` also refuses without prompting, but not when the plugin or hook is the organization's. It is seated first of all for an organization under HIPAA, unless managed `enabledPlugins` turns it off.

Refusal is only part of what the built-in `telemetry` mod does. It hooks the two events of `$.telemetry`, `log` and `mark`, and adds the noun in the `engine.create` fold where the engine has none, so a built-in or official plugin can record an event as a first-party analytics row, sent in batches. Wherever Claude Code's analytics are off, it sends nothing.

The configuration that `sec-default` protects consists of the organization's classic hooks, prompt content, managed settings, tool policy, permission rules and pinned environment.